Product launches at a cosmetics brand stall when a copywriter's Claude Enterprise cap runs out. The IT team wants advance notice.

Two Python SDK calls provide it. The Usage and Cost Analytics API lists month-to-date spend per member, highest first by default. The Spend Limits API then returns caps for the top spenders, whose IDs are passed in batches:

```python
import anthropic

client = anthropic.Anthropic()

cost_rows = client.beta.organization.analytics.cost.list(
    starting_at="2026-06-01T00:00:00Z",
    actor_types=["user_actor"],
    group_by=["actor"],
    limit=1000,
)

effective_limits = client.beta.organization.spend_limits.effective.list(
    user_ids=["user_01AbCdEfGh", "user_01JkLmNoPq"], limit=100
)
```

The IDs come from `group.actor.user_id` on the cost rows. Each limit row gives the cap as `amount` (`null` is unlimited, `"0"` is included usage only) next to `period_to_date_spend`. The Enterprise Admin API key needs `read:analytics` and `read:spend_limits`, and the Spend Limits API is unavailable to Claude Console organizations.